Auditing a catalog, matching payments to orders, checking the store connection, finding low stock, importing a supplier's prices and editing products are separate jobs for a Horoshop (Хорошоп) seller. In that order, the skills check-catalog, check-payments, connect-horoshop, control-stock, import-price-list and manage-catalog address them. All six appear in the Claude marketplace listing of Store Manager for Horoshop by MakeBox.